Time savings that show up in some runs and not in others are what to expect after a coding agent stops forcing its lead to halt for subagents. Runs where the lead picks up other work account for the gain, and they pull down the average time to completion. The reason for the uneven pattern is a behavior of Claude Fable 5.1: as lead agent it frequently waits for subagents even when it is allowed to go on.